SEO & GEO & AEO Optimizer - Automations.app, a plugin on the claude.com marketplace, checks six technical aspects of a website according to its listing: robots.txt, sitemaps, indexing, canonicals, site speed and schema. These checks are among the tasks that the listing names for the plugin, which offers 19 skills for technical SEO (search engine optimization), GEO, AEO and AI search readiness.